**Worked example: matching a researcher's needs to the 10x Genomics Cloud extension**

Suppose a researcher has single-cell data and wants to analyze it on the 10x Genomics Cloud platform by talking to Claude. The relevant tool is the 10x Genomics Cloud extension, which lets Claude interact with that platform. Its page in the Claude plugin marketplace is claude.com/marketplace/plugins/10x-genomics-cloud. The listing says that single-cell analysis pipelines can be launched, monitored and managed directly through conversation, so each of the researcher's needs can be raised as a request in the chat.

The table pairs each need with the capability that the listing describes. The order is illustrative, since the listing gives capabilities rather than a required sequence.

| What the researcher needs | Listed capability |
|---|---|
| The data has to be sent in for analysis. | Upload data |
| A Cell Ranger run has to be started. | Execute Cell Ranger analysis |
| The researcher wants to know how far the run has advanced. | Track pipeline progress |
| The outputs have to be collected. | Retrieve results |
| The researcher wants to check quality. | Perform quality control checks |

In this example, the researcher would first ask Claude to upload the data and then ask it to execute a Cell Ranger analysis, which launches a pipeline. A later question about the status of the run draws on progress tracking, the monitoring side of the extension. Two further requests, one to retrieve the results and one to perform quality control checks, use the remaining capabilities. All five needs fall within what the marketplace listing says users can do with the 10x Genomics Cloud extension for Claude.